# Checklist before quoting a Claude SWE-bench Pro number on a slide

Use this list when citing Anthropic's cost-and-score measurements of Claude models on SWE-bench Pro, a public benchmark of software engineering tasks.

**☐ State the denominator.** Three counts exist:

- **482** is the subset picked to work with Anthropic's evaluation harness.
- **478** remains after removing four problems that break when grading containers reach only internal package mirrors. One has a test that needs a live website, and the reference solution fails on the other three.
- **463** remains after removing 15 more whose reference solution fails with no network access. Claude Fable 5.2 comparisons use this count.

**☐ Name the model, effort, date and number of runs.** A complete citation reads: "Claude Fable 5.1, default effort, one run on August 26, 2026: 92.3% of 478 problems solved, at $1.19 USD per solved task."

**☐ Keep leaderboard scores off the same chart.** Results on the subset are not comparable to the public SWE-bench Pro leaderboard.

**☐ Keep system card scores off it too.** The Claude Opus 5.5 system card reports SWE-bench Pro results at `max` effort on a different problem set.

**☐ Prepare for the recall question.** Recall here means a model reproducing parts of a public task seen in training. A model judge flagged problems with strong signs of it, and Anthropic recounted its caching, model, effort, upgrade and re-run comparisons without them. No comparison reversed and no tie broke. Gaps in score moved by under 2 points, and the largest change in a cost ratio was within 11% of its value.

**☐ Do not call the results recall-free.** Models might have seen the unflagged problems as well, so an effect remains possible. Confirm any comparison that drives a decision on your own tasks.